Tom, an operations lead, asks what happens if the step that checks holdings for bad data fails partway through a review. Would the allocation numbers go out unchecked?

The portfolio-rebalance-review skill in Anthropic's Claude for Financial Advisors plugin runs a data-sanity gate before drift analysis (Step 2). Claude dispatches it to a subagent:

```
Agent(claude-for-financial-advisors:holdings-sanity)
```

It runs in the foreground (`run_in_background: false`) so that the result arrives within the same turn. Claude hands it the holdings data, the reported portfolio or household value, and the sleeve structure from the IPS (investment policy statement) or model if one is on file.

If the dispatch errors, is refused because the concurrent-subagent limit is reached, or hasn't returned by the time Claude would end its turn, Claude runs the gate's seven checks itself. It never ends its turn or starts Step 2 with the gate outstanding.